# How to Introduce Context Compaction into a Python Agent

SDK-based context compaction summarizes an agent's conversation history once token usage exceeds a threshold, then continues from the summary alone. It is set with the `compaction_control` parameter and needs Python 3.11 or higher and the Anthropic SDK 0.74.1 or later. These steps come from the Claude Cookbook tutorial of November 24, 2025, which points Opus 4.6 users to server-side compaction instead.

1. **Find the natural compaction points.** Before choosing any number, look for the places where the workflow finishes a unit of work. Typical points come after each item is processed or after each phase is completed.

2. **Pick a starting threshold.** The threshold is the token count above which compaction fires. If the workflow has clear per-item boundaries, begin aggressively, at 5k-10k tokens. That range is conditional on those boundaries, and tasks that require extensive historical context call for higher thresholds.

3. **Write a custom summary prompt.** The summary prompt is the instruction sent as a user turn when the threshold is crossed. A summary always drops some detail, so name the information that has to survive. For an agent that handles support tickets, the list could include ticket IDs, priorities, assigned teams and progress status.

4. **Watch it run.** Monitor when compaction triggers, and verify that the quality of the agent's work holds up after the history has been replaced.

5. **Tune the threshold.** Treat the first value as a starting point and adjust it to the specific needs of the workflow, using what the monitoring shows.